**Q: Claude Code just told me "Login expired · Please run /login". Did I break something?**

No. Claude Code tried to renew your saved claude.ai login, and the OAuth service rejected the refresh token it had stored, which is the token used for that renewal. You may see either wording:

```text
Login expired · Please run /login
Login expired · Sign in again to continue
```

Model requests stop at that point unless another saved credential takes over. Run `/login` at the Claude Code prompt to sign in again. One variant is different: a `Login expired` message ending with `or re-authenticate your Anthropic profile` is the separate "Anthropic profile login expired" error.